The kitchen renovation is finished, and contractor Joanne wants that job out of sight in Claude Cowork. She hesitates because the job's photos and estimates live in a folder on her laptop, and she may need them next year.

Archiving the project is the right step. When a project is archived in Claude Cowork, its metadata is removed from the user interface (UI), but it is not removed locally. Any related files or folders stored on her computer are not affected, so the photos and estimates remain on the laptop as they were.

If Joanne also wanted those files gone from her disk, archiving would not accomplish that, since it leaves them untouched.